**Q: Checking my reading of the `anthropic_beta_claude_tag_slack_workspace` schema in Anthropic's Terraform provider: `default` and `slack_default` under `sources` have nothing inside them, right?**

That reading is correct. `sources` names the settings level that each value in `settings` comes from, and under `sources.guest_policy` and `sources.instructions`, the `default` and `slack_default` levels have no nested attributes.

The other four levels carry identifiers. `slack_channel` holds `slack_channel_id`, the channel's identifier, and `slack_parent_channel` holds `slack_channel_id` for the parent channel, both starting with `slch_`. `slack_workspace` holds `slack_workspace_id`, starting with `slws_`. `slack_grid_channel` holds a `slack` block with Slack's own `channel_id`, starting with `C` or `G`, and `workspace_id`, starting with `T`. All of these attributes are read-only.